**Is my file storage ready?**

Seeing `the file store works: the server wrote, read and deleted an object` means a self-hosted Claude Managed Agents server's storage for the preview Files API is ready. Seeing `the file store failed its check` means you should look at that line's `error` field for the cause. Seeing neither means checking the logs for whether the server started. On Docker Compose, search with `docker compose logs cma-server | grep 'file store'`. On Kubernetes, use:

```bash
kubectl -n cma-server logs -l anthropic.com/role=server --tail=-1 | grep 'file store'
```

Both lines come from the store test that each server runs at startup.